**Q: One of my damages theories is a stretch. What does the litigation-legal demand-draft skill do with a shaky argument like that?**

It has Claude flag the weakness for you, the sender, rather than dress the point up as solid. The demand-draft skill in the claude-for-legal litigation-legal plugin applies this when contract language is ambiguous, when authority cuts the other way, or when a damages theory is a stretch. The flag states why the claim or theory is weak and offers three options:

- (a) press it with an alternative framing
- (b) drop it and rely on a stronger claim
- (c) keep it as a hook but hedge the language

The flag is marked `[review — strategic call]`.